**Telling a lost message thread apart from other 404s**

*Writing error metrics for our Messages API client. Which field identifies "this thread is gone" when we use message threads?*

Look at `error.details.error_code`. With message threads (beta, header `message-threads-2026-08-12`), the Claude API holds the conversation briefly so that a continue request sends only new messages. When the API can't continue the thread, that request gets HTTP 404 with the code `thread_not_found`.

The status alone is ambiguous, because a request naming a model that doesn't exist also returns 404. Check the code before your client replays the full conversation. Your metrics can't be split by cause from the error either: the response never says why the thread couldn't be continued.